An online bookstore exposes separate search and orders MCP servers to Claude, each under its own subdomain. The developer is about to issue a server certificate naming only the bare hostname copied from the Claude Console.

That certificate would miss a requirement. For MCP tunnels on Claude Platform (research preview), the server certificate's Subject Alternative Name (SAN) must include the wildcard `*.<tunnel-domain>`. The manual Docker Compose install, used without programmatic access, handles this with an OpenSSL extension file:

```bash
cat > data/tls.ext <<EOF
subjectAltName = DNS:${TUNNEL_DOMAIN},DNS:*.${TUNNEL_DOMAIN}
authorityKeyIdentifier = keyid,issuer
extendedKeyUsage = serverAuth
EOF
```

`TUNNEL_DOMAIN` must be exported first, with a value of the form `abcd1234.tunnel.anthropic.com`. The file lists both the domain and its wildcard, and also sets the authority key identifier and `serverAuth` usage. It is applied by passing `-extfile data/tls.ext` to `openssl x509 -req` when the CA signs the certificate.